AWS Transform, the Claude marketplace plugin for migrating, modernizing, and upgrading codebases to AWS, persists its state between sessions. A migration therefore does not have to be finished in one sitting. A user who stops partway through can come back in a later session and resume where they left off.